**The `enabled` flag in plugin settings frontmatter**

The `enabled` field is a YAML frontmatter entry that the plugin-dev plugin-settings reference recommends for a Claude Code plugin's `.claude/plugin-name.local.md` file. It gives explicit control over whether the plugin acts. Its benefit is temporary deactivation: the plugin can be switched off while the settings file stays in place. multi-agent-swarm's notification hook, for example, exits with status 0 whenever the value is anything other than `true`.

```yaml
enabled: true
```